**We run Claude Fable 5 in production and I just saw it marked "legacy." Does that mean it has been shut off, or is about to be?**

It hasn't been shut off. The lifecycle status of Claude Fable 5 is Active (legacy), so the model remains in service even though Claude Fable 5.2 has become the current Fable model. On timing, Anthropic's commitment is that Claude Fable 5 retires no sooner than June 9, 2027, one year after its June 9, 2026 release. Read that date as the earliest possible retirement and not as a scheduled shutdown day. For planning, you can count on `claude-fable-5` until June 9, 2027, and use the time before then to evaluate a move to Claude Fable 5.2.